# How to add Claude Code managed settings for Claude Desktop 19.39161.1

Three changes for third-party (3P) deployments in Claude Desktop v19.39161.1 (2026-12-17) involved a key in Claude Code's managed settings. Add only the keys that your deployment needs.

1. **Cap concurrent subagents.** The release let a session run 64 subagents at once (32 with 4 GB of memory or less) instead of 20, which can raise the cost of large jobs or run into rate limits. Put `CLAUDE_CODE_MAX_CONCURRENT_SUBAGENTS` under `env`, with the limit that you want.

2. **Turn off background work if hooks need command output.** In the Code tab, where a hook or plugin reads results, a command became able to move to the background after a minute. `PostToolUse` hooks then miss what it printed. Setting `CLAUDE_CODE_DISABLE_BACKGROUND_TASKS` to `1` under `env` stops all background work.

3. **Keep Desktop's policy.** If the key from step 1 or 2 is your first managed setting, also set `parentSettingsBehavior` to `"merge"`.

4. **Cover WSL on Windows.** If people use WSL sessions and you added either `env` key, set `disableWslSessions` to `false`. This key belongs in machine policy.

5. **Decide on Code Mode.** The new setting `codeModeWithSandboxEnabled` is off by default. With `true`, people on cloud providers can use Code Mode, which is experimental, where you require the Code sandbox. Claude's scripts then run outside that sandbox. If Claude Code's managed settings require a sandbox too, set `sandbox.allowCodeMode` to `true` in them.

| Key | Location | Value |
|---|---|---|
| `CLAUDE_CODE_MAX_CONCURRENT_SUBAGENTS` | managed settings, `env` | your limit |
| `CLAUDE_CODE_DISABLE_BACKGROUND_TASKS` | managed settings, `env` | `1` |
| `parentSettingsBehavior` | managed settings | `"merge"` |
| `sandbox.allowCodeMode` | managed settings | `true` |
| `disableWslSessions` | machine policy | `false` |